Zero positions from a platform such as iCapital, Addepar or CAIS does not prove that a client owns no alternatives, since the advisor might simply lack the entitlement to view that book. Claiming one cause over the other would be a guess. Claude is therefore instructed to name neither as the reason and to recommend an entitlement check when the advisor was expecting holdings. The rule comes from Anthropic's Claude for Financial Advisors plugin, in its alts-brief skill.